**Q: A user types a question into my MCP-backed app. Do I send it to Claude right away, or does something need to happen first?**

One step comes first: getting the tools. Claude needs to be given the available tools with the request, so your server collects them before calling it. With the Model Context Protocol (MCP), the order is:

1. The user submits a question, such as "What repositories do I have?", to your server.
2. Your server asks its MCP client for the tool list.
3. The client sends a `ListToolsRequest` to the MCP server, which replies with a `ListToolsResult` containing all available tools.
4. Your server makes the initial Claude request with the question plus those tools.

Claude then analyzes the tools and decides whether it needs to call one to answer properly.